**An agent still waiting for a yes that nobody saw**

A property-management app in Go has a Claude Managed Agents agent that needs a manager's sign-off before one of its tools runs. The app crashed while such a request was pending. After reconnecting, it marked that event as already seen and never asked anyone.

Deduplication doesn't settle paused calls. A tool call whose evaluated permission is `ask` is paused for the client's decision, and that holds for an `ask` in the listed history that has no confirmation and no result. The app answers it as it would on the live stream, with `OfUserToolConfirmation`:

```go
_, err := client.Beta.Sessions.Events.Send(ctx, session.ID, anthropic.BetaSessionEventSendParams{
    Events: []anthropic.BetaManagedAgentsEventParamsUnion{{
        OfUserToolConfirmation: &anthropic.BetaManagedAgentsUserToolConfirmationEventParams{
            ToolUseID: pausedEventID, // ID of the paused call's event
            Result:    anthropic.BetaManagedAgentsUserToolConfirmationEventParamsResultAllow,
        },
    }},
})
```

To refuse, `Result` is `anthropic.BetaManagedAgentsUserToolConfirmationEventParamsResultDeny`, which is also the answer to send when nobody is attending.